A trust weight of 0.8 goes to material that reveals how a company's brand guidelines turn up in working content. A presentation template carrying brand messaging qualifies, as does an email sequence whose tone is established, a sales playbook that guides messaging, or any template in active use by a team. Pitch deck templates in Google Slides and email templates in Outlook are among the given examples. The Brand Voice plugin by Tribe AI groups these under the category name OPERATIONAL in the source ranking of its discover-brand skill.